# Questions and Answers: Payload Shapes in the Zoom Video SDK for Web

A payload is the data that an event hands to its handler. These answers cover payload shapes in the Zoom Video SDK for Web, as given in the events reference of the partner-built Zoom plugin in Anthropic's knowledge-work-plugins repository.

**Do participant events deliver one person or several?**
Each delivers an array of `Participant` objects. This holds for `user-added`, fired when participants join, for `user-removed`, fired when they leave, and for `user-updated`, fired when properties such as name, mute or video change.

**Does `active-speaker` deliver an array as well?**
It does. The event fires when active speakers change, and every item has a `userId` and a `displayName`. Order carries meaning, since items are sorted by volume with the loudest speaker at the front.

**How do two similar screen share events differ?**
Both include a `userId`, but their other field differs. Someone starting or stopping a share fires `active-share-change`, which uses `state`. A change in a peer's share state fires `peer-share-state-change`, which uses `action`.

```typescript
client.on('active-share-change', (payload: {
  state: 'Active' | 'Inactive';
  userId: number;
}) => {});

client.on('peer-share-state-change', (payload: {
  action: 'Start' | 'Stop';
  userId: number;
}) => {});
```

**Which event reports the size of received video?**
That is `video-dimension-change`, fired when received video dimensions change. It provides `width`, `height` and a `type` equal to `'received'`.

**Where can a handler read `fps` or `quality`?**
Both belong to `video-detailed-data-change`, which fires when video quality details change. Alongside `userId`, it has four optional fields: `width`, `height`, `fps` and `quality`, the last being of type `VideoQuality`.